**Q: What does the top of a hold notice look like when I use the built-in template in Anthropic's claude-for-legal litigation plugin?**

The legal-hold skill in the litigation-legal plugin uses its default template when no house template is configured. That template is headed:

```
[PRIVILEGED & CONFIDENTIAL — ATTORNEY-CLIENT COMMUNICATION]
```

After the date, recipient, sender and subject lines, it tells the custodian (the person asked to preserve material) why the notice has arrived. The dispute or investigation gets one sentence, written to avoid prejudicial detail. A numbered list of scope items follows under "EFFECTIVE IMMEDIATELY, you must preserve:". The first item covers documents, emails, text messages, Slack/Teams messages and other communications relating to the first scope topic. The skill also says to confirm the correct marking for your jurisdiction and matter.